**`auth` on a `mantle` upstream**

The `auth` block of a Claude apps gateway `mantle` upstream is optional and accepts the same keys as an Amazon Bedrock upstream's `auth` block, with `auth: {}` selecting the AWS default credential chain. Mantle has its own IAM actions that must be granted. If the upstream sets `assume_role`, grant them to that role. Otherwise, grant them to the upstream's AWS identity. The `mantle` provider requires Claude Code v2.1.283 or later on every gateway replica.